An Owner on a Claude Team or Enterprise plan who lists the outside providers behind visual and interactive content will note Google Maps for maps and weather, and Bing Image Search for image results. One feature in the group adds nothing to that list, since no third-party service takes part in it. That feature is interactive inputs.